Pasting a code into the terminal is the last step when you sign in to the Claude Console from a host where the `ant` CLI has no local browser to open. Normally a single command, `ant auth login`, launches the OAuth flow in your browser. On a remote host, you have the CLI print the authorize URL, then copy the code that comes back into the terminal. The flag that selects this behavior is `--no-browser`.

```bash
ant auth login --no-browser
```